**Q: I write a lot of RFCs, and I'd rather not re-attach our template and style rules every single time. Is there a way to make them stick in Claude Cowork?**

Create a project from your RFCs folder. Doing so keeps three things attached: your RFC template, your review checklist and your team's writing conventions. For an individual design doc, you still point Claude at a working folder holding that proposal's materials, such as `RFCs / 0087-streaming-events` with its notes and architecture diagram. Claude reads from that folder and writes the draft back to it, while the project holds on to the standing material that applies across your RFCs.